NuGet is the packaging format through which C# projects receive Anthropic's SDK for Claude Platform. Once a project uses it, any type whose name starts with `BetaManagedAgents` is one of the classes for Claude Managed Agents, which the SDK supports in beta. A developer who wants to read those classes or confirm a method signature goes to the Anthropic C# SDK's repository, `anthropic-sdk-csharp`, under `github.com/anthropics/`.